**Why a Claude subscription shows the payment method's address**

A subscriber may notice that the address on their Claude account is the same one attached to their payment method. This automatic matching is how billing addresses work on three plan types: Pro, Max and self-serve Team. Sales-assisted Team plans and Enterprise plans behave differently, because those customers edit the address directly under Settings > Billing > Billing Addresses.